**We're putting Claude Managed Agents into a Java service, and half the team wants a bootstrap class that creates agents and environments. Is that what Anthropic suggests, or is there a better home for those definitions?**

The recommended home is a set of version-controlled files. You define your Managed Agents agents and environments as files and sync them with `ant apply`, a command of the Anthropic CLI (`ant`). Your Java application then keeps the agent ID and uses it to create sessions.

A bootstrap class can work, since the Anthropic Java SDK offers `client.beta().agents().create` and `client.beta().environments().create` in its beta namespace. Those calls are intended for situations where you must provision programmatically. If you go that way, run the agent creation during setup and never while serving a request.